**A plugin command that collects input, calls one MCP tool and confirms**

To have a Claude Code plugin command ask the user for item details, make a single Model Context Protocol (MCP) call and then confirm that the item was created, the command's frontmatter pre-allows exactly that tool: `allowed-tools: ["mcp__plugin_name_server__create_item"]`. The three steps are then written below the frontmatter, as in the example file `create-item.md`. The mcp-integration skill in plugin-dev calls this arrangement the Simple Tool Wrapper.